Limited engineering capacity shaped how one startup judged AI models: it wanted an out-of-the-box solution that didn't need too many contexts and fine-tuning. Setareh Lotfi, the company's technical leader, called this "the biggest evaluation gap." Anthropic's case study says the startup valued Claude, which it accessed through Amazon Bedrock, for performing well without extensive fine-tuning. The startup was Aura Intelligence, a workforce analytics company.